A QA tester reads a log in which Claude asked, in a single turn, to open a page, click a button, type some text and look up a ticket number. The click failed. The typing never happened, yet the ticket lookup went through, and he suspects a bug.

This is how the tool runner in the Anthropic Python SDK (`client.beta.messages.tool_runner`) treats the beta browser toolset, `browser_toolset_20260801`. The runner executes a turn's browser actions in order and stops at the first one that fails or is refused. A refusal can come from his own `url_policy`, `file_policy` or `confirm` checks, which run before a call reaches the browser driver.

In his log, `navigate` ran, `left_click` failed, and `type` was therefore skipped. The ticket lookup is a separate tool outside the toolset, and other tools in the same turn still run.